Two friends compare screens over lunch. Dev, a freelance illustrator on Claude Pro, has a single Plugins page. Anneke, who uses Claude through her engineering firm's Team plan, still sees separate tabs for skills, connectors, and plugins, and she wonders whether she missed an update.

The difference comes from their plans. Claude's unified Plugins page is already available on Free, Pro, Max, and Ultra. For Team plans the rollout is gradual and begins on November 30, 2026, so Anneke may not see the page on that exact date. Enterprise plans receive it in the following weeks, switched on by default. Once it reaches an account, the page appears both on the web and in the Claude Desktop app.